Task 4 Verification, in the Task 5 (Report Assembly) checklist of Anthropic's initiating-coverage skill, confirms that 25-35 chart files exist, that they can be opened, and that a chart index was created. Four charts are mandatory: revenue by product (stacked area), revenue by geography (stacked bar), DCF sensitivity (heatmap) and a valuation football field. If any verification on the checklist fails, the skill says to stop and complete the missing task first.